# Questions and answers on household questions to CAISey

These answers come from `providers/cais/ask-caisey.md`, the file in Anthropic's Claude for Financial Advisors plugin (repository anthropics/claude-for-financial-advisors) that sets out how Claude asks CAISey, CAIS's assistant, about a client's alternative investments through the `ask_caisey` tool.

**Does naming a household precisely guarantee figures in the first answer?**
No. CAISey may give no figures at all, list the households whose names match and ask which one is meant. The file states that this has happened even when the question used the household's name exactly as CAIS records it.

**If Claude replies with the household's name, has it spent its follow-up?**
It has not. The reply and the follow-up are counted separately, so a thread can take three calls: the question, the reply and one follow-up for the fields CAISey left unstated.

**What must an opening answer about a household say to be accepted?**
It must name exactly one household, and that must be the one asked about. CAISey often gives the name as a link to the household's record in CAIS. If the subject is an account, the answer must name that account as well, in the household it names.

**What happens when the opening answer falls short of that?**
An answer saying that CAISey found no household by that name yields `NOTHING FOUND`. An answer naming another household yields `IDENTITY MISMATCH`, and so does one that gives figures without naming any household.

**Does the check apply to a question about a fund or a topic?**
A question that names no household has no household to check, since its answer is about the fund or the topic it asked.